So that a user who opens the workbook finds sensitivity tables that already work, with no manual intervention, every data cell has to be filled programmatically. The output of each cell is an implied share price, obtained by rerunning the entire discounted cash flow (DCF) calculation with the assumptions shown in that cell's row and column headers. Complexity is no excuse for blanks, because a Python loop can produce the formulas. Also banned are linear approximations, placeholders and notes describing manual steps. Claude receives these instructions from the `dcf-model` skill in the anthropics/financial-services GitHub repository.